CAISey, the assistant of CAIS, names its threads itself, according to `ask-caisey.md` in the Claude for Financial Advisors plugin. The name comes from a thread's first question and may change when the thread is continued. A thread whose first answer looked nothing up gets no name and shows in the advisor's history as "New Chat", like an empty chat. Because of this, the file has an opening question always name its subject, and it never has a thread found by its name.